**Is there a switch to turn on prompt caching for Claude Code on Microsoft Foundry, and can the cache last longer than a few minutes?**

You don't need to switch it on, because prompt caching is enabled automatically. The default TTL (time to live, the cache's lifetime) is 5 minutes. To request a 1-hour TTL instead, set `ENABLE_PROMPT_CACHING_1H`.

Bash or Zsh:

```bash
export ENABLE_PROMPT_CACHING_1H=1
```

PowerShell:

```powershell
$env:ENABLE_PROMPT_CACHING_1H = "1"
```

The longer lifetime has a cost: cache writes with a 1-hour TTL are billed at a higher rate. Claude Code also lets you choose TTLs yourself if you want one value for the main conversation and a different one for the requests it makes outside that conversation.